Ask what a single request into a Claude app's flow carries besides the user's text. The answer might be a PDF or image, a user profile or metadata, a summary of earlier conversations, a prefix of prior turns, or a container image or workspace for an agent. In many apps the answer is nothing beyond the prompt. Whatever the app actually consumes, every test case must supply, without being bent into a preset schema, and that bundle defines the eval input.